Copying a colleague's settings, a developer at an auction house ends up with a relay address containing a placeholder for the model name. The lot-description agent's relay has no such path: it exposes one Messages route, takes Claude API requests, and knows models by company names.

On a self-hosted Claude Managed Agents server, that is the `anthropic-messages` gateway format. Its `url` is the whole URL of the Messages route, with no `{model}` in it:

```yaml
inference:
  provider: gateway
  gateway:
    url: "https://llm-gateway.example.com/v1/messages"
    format: anthropic-messages
    model_map:
      claude-opus-5-6: "corp-claude-opus"
      claude-sonnet-5: "corp-claude-sonnet"
```

Agents keep naming Claude API IDs such as `claude-sonnet-5`, and `model_map` gives the ID that the gateway expects for each. Every value in the map is quoted, and the server refuses a model with no entry. A `credentials` block under `inference` supplies the gateway's key or token.